**Getting an MCP sign-in link from a Linux SSH host (Claude Desktop)**

To sign in to an MCP server used in a Claude Desktop SSH session, you approve a link in your computer's browser. That link appears under `Please authorize this client by visiting:` when you run the server's command on the remote machine and keep it running. Beforehand, `kill` any existing processes for that server: this remote command lists them, PID first, and the ones to stop contain the server's URL.

```bash
pgrep -u "$(id -un)" -af '^[^ ]*node [^ ]*/mcp-remote '
```

Next, in that terminal, run the command from `claude_desktop_config.json`, such as `npx mcp-remote https://mcp.example.com/mcp`. The procedure covers Linux remote machines and entries with no `env` block that run `mcp-remote`.